A podcast production tool runs long scripting jobs and recently turned on Resumable Messages, a Claude API beta. Its old code for picking up paused work simply resends the conversation, and some of those resends now return a 400 error.

The jobs use the advisor tool (Messages API, beta header `advisor-tool-2026-03-01`), where an executor model consults an advisor model mid-generation. A response can stop with `stop_reason: "pause_turn"` while an advisor call waits to run. Ordinarily the application appends the assistant message unchanged and sends the request again with the same tool and header.

Enabling Resumable Messages changes the procedure: a `pause_turn` response is continued using its resumption token. A continuation request that has Resumable Messages enabled but lacks a token can return a 400 error, which matches this symptom. The resume code needs to supply the token for the paused response.